**Code review: a Claude Code hook that tests the wrong folder**

The team starts worktree sessions from the desktop app, so Claude edits files in a git worktree, a separate checkout with its own branch. This hook script was submitted to run the tests on Claude's changes:

```bash
cd "${CLAUDE_PROJECT_DIR}" && npm test
```

**Comment 1: the directory is wrong.** In a worktree session started from the desktop app, `${CLAUDE_PROJECT_DIR}` points at the main checkout's root, and hook commands run in that folder. Claude Code also reads settings, hooks, skills, agents, commands and `.mcp.json` servers from there. The script therefore tests the main checkout's files. Take the worktree's path from the hook's `cwd` input field to reach the files Claude is working on:

```bash
WORKTREE=$(jq -r .cwd)
cd "$WORKTREE" && npm test
```

**Comment 2: the variable's target varies.** Some desktop worktree sessions read project configuration and run hook commands in the worktree, such as an SSH session opened on a subfolder of the repository. `${CLAUDE_PROJECT_DIR}` points at the worktree in those sessions, so the original script would behave differently from one session type to another.

**Comment 3: don't assemble the path by hand.** Appending `.claude/worktrees/` and a name to the project directory is fragile. A `WorktreeCreate` hook takes over from the default `git worktree` logic completely and can put worktrees in another location.

**Comment 4: instructions follow the worktree.** If this change adds testing guidance to `CLAUDE.md` or `.claude/rules/`, note that desktop worktree sessions load those files from the worktree, so the text has to be present in that checkout.